"Recordings and Transcripts Edge Cases" in the Zoom plugin's Contact Center reference covers recording rows that exist while the media or transcript is unavailable, and transcript downloads that fail or return a payload that differs from expectations. It advises checking recording duration and status before download attempts and handling not-ready and no-recording states explicitly. For newly completed engagements it advises retrying with bounded backoff, and it recommends keeping fallback handling for empty or partial recording metadata.